**Q: I assume any `claude -p` run that hits a full disk exits nonzero, so my CI script only checks the exit code. Safe?**

That depends on the output format. When Claude Code can't save everything from a `claude -p` run because the disk is full or the disk quota is used up, it exits with code 1 if the output format is text or `json`. It also exits with code 1 when the message names `output sent to a file`.

Other `stream-json` runs keep their usual exit code, so an exit-code check alone can miss the save failure there. The failure is reported on stderr in a `Claude Code could not save` line, which your script can look for in those runs.